The agent object of Claude Managed Agents, the persisted configuration that each session references by ID, consists of nine top-level fields:

- `name` (string, required)
- `model` (string or object, required)
- `system` (string)
- `tools` (array)
- `mcp_servers` (array)
- `skills` (array, max 500)
- `description` (string)
- `multiagent` (object)
- `metadata` (object)

Everything below the first two entries is optional, so a creation request may omit any or all of the last seven.